**Showing only the Cloud gateway screen in Claude Code for Claude for Government**

On a device set up for Claude for Government, Claude Code offers a single **Cloud gateway** screen in place of its sign-in choices. An IT administrator produces that behavior through the device's managed settings, which need Claude Code 2.1.336 or later; the tool is in early access there. The line responsible is mandatory and assigns `"gateway"` to `forceLoginMethod`:

```json
"forceLoginMethod": "gateway"
```